Priya leads a small web team that has Claude fix bugs from a Slack channel through Claude Tag. After each change she skims the diff herself, hunting for unescaped user input or an API key pasted into a file, and she wants a second check that doesn't depend on her spare minutes.

Anthropic's **Security Guidance** plugin for Claude Tag covers this. A plugin is a packaged set of skills, meaning reusable instructions for a tool or process. This one has Claude review the code it writes, checking for vulnerabilities such as injection, cross-site scripting, and hardcoded secrets.

Priya should know its limit: the plugin flags problems and suggests fixes, but it doesn't block a commit or a push. It is also off by default, so an admin has to add it on the **Skills and plugins** tab or on a bundle's page.